To show who fills which position in a deal, Claude is instructed to build a table with one column each for Role, Contact, Title, Engagement and Source of role. Gaps come after it, and Candidates after that. The table is called a role map, and together the three parts form the buying-committee output specified by the account-research skill of the Common Room plugin, which lives in Anthropic's knowledge-work-plugins repository on GitHub.